An IT administrator at a logistics firm keeps a spreadsheet of everyone who belongs to the company's Anthropic organization, and she updates it by hand whenever a colleague mentions a change. She wants a script that can fetch the roster as it stands today.

The Claude Compliance API has an endpoint for this job, called List organization users. A `GET` request to `/v1/compliance/organizations/{org_uuid}/users` returns the people who are currently user members of the organization named in the path. She replaces `{org_uuid}` with her organization's UUID:

```bash
curl https://api.anthropic.com/v1/compliance/organizations/$ORG_UUID/users \
    -H 'anthropic-version: 2026-10-21' \
    -H "Authorization: Bearer $ANTHROPIC_COMPLIANCE_API_KEY"
```

The members arrive in the response's `data` array, each with an ID, account creation timestamp, email address, full name and built-in role, which her script can write into the spreadsheet.